**Q: What do I put in the request body when creating an RBAC group via the Claude API? Any length limits?**

Just one field: `name`. The Create RBAC Group endpoint, `POST /v1/organizations/rbac_groups`, takes a single body parameter, a string that names the group. It must be at least 1 character and at most 255 characters long, so an empty string is too short and anything past 255 characters is too long.

A complete body looks like this:

```json
{
  "name": "Engineering"
}
```

Fields such as `id`, `role_ids` and `source_type` appear in the response object but are not things you send. This endpoint belongs to the RBAC Groups API, which only Claude Enterprise organizations can use.